Someone who would rather navigate Claude's menus in Italian or Indonesian than in English can do so in a browser or on a computer. Anthropic offers the interface in more than one language, and this multilingual support applies to two places: the Claude web application and the Claude desktop application.